A practice lead has spent years building routines in the software her group already uses. Now that the group is organizing more of its work in Claude projects, she wonders whether those familiar routines have to stay behind or can come along.

For a group that runs on Intapp Celeste, the Intapp Celeste connector, which gives Claude access to Intapp Celeste products, is aimed at this question. Its Claude Marketplace listing states the purpose this way: "Ensure the workflows you rely on from Intapp Celeste are available to integrate into your Claude projects with the governance your clients demand." According to the listing, then, the workflows she depends on become available to integrate into Claude projects, and the governance promise is the listing's claim as well. She starts from the listing's "Add to Claude" button.